Whether a Messages API call to Claude runs at standard or fast speed, it reaches the same endpoint, `/v1/messages`; adding `speed: "fast"` only selects faster inference on a supported model. Zero data retention, abbreviated ZDR, applies regardless of that setting. The feature that `speed: "fast"` enables, fast mode, therefore has the status "eligible" for ZDR, subject to the restrictions that apply to Covered Models.